# Prompt review: asking Claude Cowork for research findings

A researcher submitted this prompt for synthesizing interview transcripts in Claude Cowork:

```
Summarize these interviews and list what people said.
```

**Comment 1: no number range.** Nothing here limits how many points come back. Asking for five to seven themes forces real clustering instead of a laundry list.

**Comment 2: no request for evidence.** The prompt never asks for quotes. Request verbatim quotes attributed by participant ID, so the evidence stays in each participant's own words and is labeled with an ID such as P01.

**Comment 3: no ending that points forward.** A findings doc should close on open questions, because those tell the team what to study next.

**Suggested replacement.** The recommended prompt addresses all three comments:

```
Synthesize the interview transcripts into a research findings doc. Cluster the observations into 5-7 themes, name each plainly, support each with 2-3 verbatim quotes attributed to participant ID, and end with the open questions the team still needs to answer.
```

It also asks Claude to name each theme plainly and sets the amount of evidence at two to three quotes per theme.

**Author's question: do I need the Design plugin first?** No. The Design plugin for Claude Cowork is a starting point that offers skills for research synthesis, handoff specs, design critique and accessibility review, but it is optional for interview synthesis. Where an admin manages plugins and has not yet made Design available, the replacement prompt above works without it.